Customer-managed keys (CMEK), which let Anthropic encrypt your data with a key from your own key management service, require organization-level access before any key can be attached to a workspace in the Claude Console. One route to that access is Enterprise Frontier Safeguards (EFS), which is in beta. An organization that doesn't use EFS contacts its Anthropic account team. Applying for Enterprise Data Controls is a further option.